`POST /v1/deployments/{deployment_id}/pause` is one of three raw HTTP lifecycle endpoints for scheduled deployments (cron-driven agent runs) in Claude Managed Agents. It suppresses future scheduled triggers. Its siblings are `POST /v1/deployments/{deployment_id}/unpause`, which resumes from the next occurrence, and `POST /v1/deployments/{deployment_id}/archive`, which is terminal. The feature is in beta, so a raw request has to send the `managed-agents-2026-04-01` header itself:

```bash
curl -fsSL -X POST "https://api.anthropic.com/v1/deployments/$DEPLOYMENT_ID/pause" \
  -H "x-api-key: $ANTHROPIC_API_KEY" \
  -H "anthropic-version: 2026-10-21" \
  -H "anthropic-beta: managed-agents-2026-04-01"
```